For years a school's Java application has drafted timetable-change notices with a model that simply answered, with no reasoning step. Its maintainer wants an ordered plan for moving that Messages API code to Claude Sonnet 5.6 (`claude-sonnet-5-6`), where thinking can't be disabled.

Code that ran without thinking needs four changes:

1. Send `thinking: {"type": "adaptive"}`, which lets the model determine when and how much to think, or omit the field.
2. Begin at `low` effort, set through `output_config`.
3. Raise `max_tokens`, since thinking uses output tokens. The Java and PHP SDKs call it `maxTokens`, and C# and Go call it `MaxTokens`. At `low` effort, add about 16,000 for coding, agents and documents, or about 1,024 for classifiers and for chat and support.
4. Handle `thinking` blocks in responses, because a Claude Sonnet 5.6 response can start with one.